Trusted devices are devices that people have registered as trusted, and a claude.ai project can be protected so that it's usable only on them. This protection is for projects in the new projects experience, one of the two kinds of claude.ai project alongside classic projects. Developers working with project tags (beta) on Claude Platform should know that no API shows which projects are protected.